When an estate document is unsigned, unexecuted or missing pages, it may not do its job, and an advisor needs to hear about it. An estate and tax brief raises such problems as points for discussion, framed as neither findings nor a legal review, with a note that re-examining the documents could change them. The underlying data is the set of per-document estate insights that Wealth.com records, and the framing is prescribed to Claude by the `estate-and-tax-brief` skill in Anthropic's Claude for Financial Advisors plugin.